**Worked example: what a long job costs on Claude Fable 5.2 versus Claude Fable 5.1**

Anthropic prices both models per million tokens, with one rate for input tokens (what is sent to the model) and another for output tokens (what the model writes).

| Model | Input, per million | Output, per million |
|---|---|---|
| Claude Fable 5.1 | $10 | $50 |
| Claude Fable 5.2 | $8 | $40 |

Suppose a job uses 2 million input tokens and 500,000 output tokens in total, spread over several requests, and only these two rates are applied.

- On Fable 5.1, input comes to 2 × $10 = $20 and output to 0.5 × $50 = $25, for a total of $45.
- On Fable 5.2, input comes to 2 × $8 = $16 and output to 0.5 × $40 = $20, for a total of $36.

The $9 difference is 20% of $45, which matches Anthropic's statement that Fable 5.2 is 20% cheaper. Both rates fell by the same fifth, so the percentage holds for any mix of input and output at equal token counts.

The job spans several requests because of Fable 5.2's limits: a 1M token context window and 128K max output tokens. Its 500,000 output tokens are well above that output maximum.

Cost is one of two changes Anthropic reports against the earlier version. The other is speed: according to Anthropic, Fable 5.2 produces its output up to 30% faster than Fable 5.1.